Zero fixed parameters and more than 2 fixed parameters are both reasons to go back to ideation in the problem selection workflow of Anthropic's Bio-Research plugin. Having none marks the project as under-constrained, while having more than 2 marks it as over-constrained, and each result returns the researcher to Skill 1. These thresholds are the red flags from Skill 4 (Parameters) in the Meta-Framework of the scientific-problem-selection skill.